**Reading the exact command Claude is about to run**

Sarah, a frontend developer, wants to inspect each shell command before Claude Code executes it, and she needs to know where the command text can be found.

A `PreToolUse` hook is the right tool: it is a shell command that Claude Code runs before a tool call executes, and it receives JSON on stdin. Three fields describe the call. `hook_event_name` is the event that triggered the hook, `tool_name` is the tool Claude is about to use, and `tool_input` holds the arguments Claude passed to that tool. For the Bash tool, the shell command sits in `tool_input.command`.

When Claude runs `npm test`, her script receives:

```json
{
  "session_id": "abc123",
  "cwd": "/Users/sarah/myproject",
  "hook_event_name": "PreToolUse",
  "tool_name": "Bash",
  "tool_input": {
    "command": "npm test"
  }
}
```

Running `jq -r .tool_input.command` on that input prints `npm test`, which she can then check however she likes.